An agent in Claude Managed Agents (beta) keeps working when its request for guidance from an advisor model produces nothing. It carries on after a generic notice, and its turn does not fail. Two situations lead to this outcome. In one, the consultation itself fails. In the other, the client deliberately drops the consultation, which it does by sending `user.interrupt` with `session_thread_id` set to the ID of the advisor's thread.